Customer research paired with CRM context is a use case that can be assembled from the component library of Anthropic's agent-sdk-workshop. The tool categories suggested for it are `knowledge` and `support`. An agent built on that pairing is described as a sales ops agent, and it appears among the starter ideas for the Freeform breakout, the exercise in which participants choose their own tools and write their own prompt.